**Seeing Claude Enterprise cost per cost center**

When finance wants a total for each code that your organization has put on its claude.ai projects through project tags, the figures are available in claude.ai. Go to **Organization settings**, open spend by project or tag (`claude.ai/admin-settings/usage/projects`), and choose the tag key, meaning the category, to group by. Tags on chats and sessions also feed that page's totals, which matters when comparing them with a report built in your own systems.